A developer runs a support-ticket router that uses Claude Haiku 4.5 for quick sorting and a Claude 4.7 model for harder cases. Her spreadsheet has one column of token counts for each model, and she wants to know which column describes Claude Haiku 5.5 before she upgrades the router.

The deciding detail is the tokenizer, the component that splits text into the tokens a model counts. Claude Haiku 5.5 uses the same newer tokenizer as Claude 4.7 and later models. It does not count text the way Claude Haiku 4.5 does, despite the shared Haiku name: identical input comes to approximately 30 percent more tokens. She should therefore treat Claude Haiku 5.5 as part of the Claude 4.7-and-later group for token counting, set aside the Haiku 4.5 column, and recount the router's prompts for the new model.